Anthropic verifies the identity of some plugin developers, and the Claude marketplace marks their plugins with a developer tier called Verified. One listing that carries this tier is the website-publishing plugin WeInc. The maker named on that listing is WeInc itself, the same name as the plugin, which appears in the Websites category.